Being a Claude Enterprise organization is necessary for reading members' Claude Academy course records through the Admin API, but it is not sufficient. An Enterprise organization with HIPAA readiness enabled is excluded, as is any organization that isn't a Claude Enterprise organization. These restrictions apply to the Claude Academy enrollments endpoint, which lists who took which of Anthropic's courses on using Claude and who completed them.